**Q: Total beginner here. How do I describe a tool and its inputs when I call Claude on Microsoft Foundry or on Google Cloud (Google managed)?**

Add an object to the `tools` array of the request body. In Anthropic's Claude Messages API examples for both platforms, a tool has a `name` and an `input_schema`, which describes the tool's inputs:

```json
"tools": [
  {
    "input_schema": {
      "type": "object",
      "properties": {
        "location": {
          "description": "The city and state, e.g. San Francisco, CA",
          "type": "string"
        },
        "unit": {
          "description": "Unit for the output - one of (celsius, fahrenheit)",
          "type": "string"
        }
      },
      "required": ["location"]
    },
    "name": "name"
  }
]
```

The schema has `"type": "object"`, a `properties` object in which each input has a `type` and a `description`, and a `required` list. Here `location` is required and `unit` is not listed. The definition is identical in both examples.